An online bookstore has one MCP server for inventory and another for orders. The developer's plan is to send requests whose path starts with `/inventory` to the first and `/orders` to the second, all under one hostname.

The proxy for MCP tunnels on Claude Platform (research preview) does not choose a route that way. Its matching considers only the hostname. The request path and query string are forwarded unchanged to the upstream MCP server, the server that a route points to. Giving each server its own subdomain in the `routes` map achieves the split:

```yaml
tunnel_domain: <tunnel-domain>
routes:
  inventory: http://10.0.2.10:8080
  orders: http://10.0.2.11:8080
```

The placeholder `<tunnel-domain>` is the base domain assigned to the tunnel, which bare subdomain keys require. Whatever path and query string the client sends will arrive at the selected server as written.